**Q: We're including stock in an offer and I'm unsure how much detail to give. What does Anthropic's offer-drafting skill recommend?**

The `/draft-offer` skill in Anthropic's HR plugin (`human-resources`, in the `anthropics/knowledge-work-plugins` repository) advises being specific about equity and names three details to state: the share count, the current valuation method, and the vesting schedule. The share count is how many shares are granted, the valuation method is how they are currently being valued, and the vesting schedule is the timetable on which the hire earns them. In the skill's output template, the Equity row of the compensation table has the form `[X shares/units], [vesting schedule]`.